**Q: We have several OAuth-protected MCP servers in Claude Desktop on 3P. The secret helper gets no arguments, so do I need one script per server?**

One script can serve them all. The `oauth.clientSecretHelper` script normally runs with the environment variable `CLAUDE_CODE_MCP_SERVER_NAME` set to the `name` of the `managedMcpServers` entry. Put the variable in double quotes, compare it with the names you expect, and do not pass it to another command:

```sh
#!/bin/sh
case "$CLAUDE_CODE_MCP_SERVER_NAME" in
  tickets) printf '%s\n' '{"clientSecret": "<secret for tickets>"}' ;;
  wiki)    printf '%s\n' '{"clientSecret": "<secret for wiki>"}' ;;
  *)       exit 1 ;;
esac
```

The placeholders stand for however you retrieve each secret. The output must be exactly the single-key JSON object, and the script must exit with code `0` within 30 seconds.